Hana, who maintains a team-chat integration, notices that every test question she has drafted ends with "give the username." She suspects the set checks only one kind of data.

The evaluation guide in Anthropic's mcp-builder skill (anthropics/skills repository) asks for MCP evaluation answers that are diverse in modality and format, while each remains a single verifiable value. It lists options by concept. A user can be answered by user ID, user name, display name, first name, last name, email address or phone number. A channel can be answered by channel ID, channel name or channel topic. A message can be answered by message ID, message string, timestamp, month, day or year. Hana keeps a few username questions and changes others to ask for a channel topic, an email address and the month a message was posted.